`Skill(mcp__docs__*)` as an `allow` permission rule in Claude Code approves all versions of the skills from the MCP server named `docs`.

```text
Skill(mcp__docs__*)
```

The rule belongs in user or managed settings and requires Claude Code v2.1.331 or later. It works for servers you added at user or local scope and for managed servers. It does not work for connectors, `.mcp.json` servers, or plugin servers. Servers can change their skills at any time, and skills can direct Claude to run code.